The attach request and the detach request for Claude Tag Bundles leave the Slack channel's or workspace's settings unchanged. Each one returns `400` in two cases tied to on-call: when the Bundle is the on-call Bundle, and when an on-call setup manages the channel or workspace. These rules apply to the Claude Tag API, a beta that is available to Claude Enterprise organizations only.